**Reading the request ID and response with anthropic-sdk-typescript**

Reading a request ID in Anthropic's TypeScript SDK uses a different name for each kind of result. On an object response it is the `._request_id` property, added on 2024-12-17 in version 0.33.0. On a stream it is the `.request_id` getter, added on 2025-01-21 in version 0.35.0 alongside beta message streaming helpers. For the response behind a stream, that same 0.35.0 release added `.withResponse()`, and the release of 2025-01-23, version 0.36.0, exposed a property named `response`.